Two minutes is how long Claude Code 2.1.281 waits for a reply before denying a dangerous removal on its own. The aim is to let unattended sessions continue: the command is refused with a hint to rewrite it instead of the session waiting on an answer. This applies to the dangerous `rm` prompt in auto mode and under `--dangerously-skip-permissions`. Users who want no timeout can disable it with `CLAUDE_CODE_DISABLE_DANGEROUS_RM_TIMEOUT`:

```bash
CLAUDE_CODE_DISABLE_DANGEROUS_RM_TIMEOUT=1
```